**Q: Are there Slack sessions that the Claude Tag retention period won't touch?**

Yes, in two groups. The **Retention period for Claude Tag sessions** setting, an Enterprise plan setting that deletes inactive sessions, doesn't cover the earlier Claude in Slack. It also doesn't cover one-to-one direct message sessions that a member starts while their Claude account is connected through another organization or a personal plan.

Other sessions can stay past the period you set. Examples are sessions from early access, runs of older routines (scheduled or run-once tasks), and coding sessions that Claude starts on a member's own account from a direct message. Don't assume that every inactive session is gone once the period passes.